When someone gives an AI instructions and the AI carries out the specific tasks those instructions describe, the roles are divided clearly: the person directs and the AI executes. Claude Academy's AI Fluency course, in the lesson "Why do we need AI Fluency?", has a name for this way of engaging with AI, which is Automation.